**Reasoning carryover to Claude Opus 5.6**

Reasoning carryover means that a model can read thinking blocks, the reasoning another model wrote earlier in the same conversation. For a conversation switching to Claude Opus 5.6, reasoning carries over from Claude Opus 5.5, Claude Sonnet 5.6 and Claude Haiku 5.5, as well as from earlier models in the Opus, Sonnet and Haiku classes. The Claude Fable and Claude Mythos classes are narrower: only Claude Fable 5.2 and Claude Mythos 5.2 qualify.